**`IBOAdmin::BroadcastMessage`**

`BroadcastMessage(message)` is a method of `IBOAdmin`, the interface for the Admin role in Zoom Windows Meeting SDK breakout rooms. It sends one message to all breakout rooms and returns a bool indicating success. The Zoom plugin's breakout rooms example, in Anthropic's knowledge-work-plugins repository, wraps it in a helper that takes a `const wchar_t*` message and does nothing if the admin pointer is null.

```cpp
void BroadcastMessage(IBOAdmin* admin, const wchar_t* message) {
    if (!admin) return;
    
    bool success = admin->BroadcastMessage(message);
    std::wcout << L"[BO] Broadcast: " << (success ? L"OK" : L"FAILED") << std::endl;
}
```